**Claude Tag: allow and block both match at the same level. Who wins?**

Block wins. In an environment hosted by Anthropic, Agent Proxy checks Bundles level by level (channel, workspace, Slack defaults, then wider attachments) and settles the request at the first level where a domain entry or Bundle credential matches. A matching entry with `{"type": "block"}` at that level refuses the request, no matter whether an allow entry or a credential there matches as well. When the matches at that level are only an allow entry (`{"type": "allow"}`) or a credential, the request proceeds. Domain entries belong to the Claude Tag API, which is in beta and limited to Claude Enterprise organizations.